Marcus maintains a CRM connector whose users pick a region in Claude before they connect. His product manager wants new users to register with their Claude account at that same moment, and asks whether the connector qualifies.

As it stands, it doesn't. Signing in with Claude, which is in beta, requires a published, Verified listing in Claude's directory, and Anthropic decides which listings are Verified. The connector itself has to meet these conditions:

- It is remote.
- It has one server address.
- Its **Authentication requirement** is **Always required**.
- It shows no form in Claude before it connects.

A region picker is exactly the kind of form that the last condition rules out. Marcus needs a connector that connects without that form, and he should check the other three conditions and the listing's Verified status before he builds the sign-in.